To find out who joined a group, read the Claude Compliance API feed from `GET /v1/compliance/activities`. A single entry can cover several new members at once, with the group given in `group_id` and the members in an optional `member_ids` array. The form of each ID tells the member kinds apart: a service account appears as `svac_...`, and a user appears under a tagged user ID. The entry's type is `group_member_added`.